**Q: We want Claude to work in our niche industry. My understanding from older ML projects is that a new domain always means retraining the model. True here?**

Retraining isn't the only route. A key advantage of prompting is that you can adapt a model to a new domain by supplying domain-specific context in the prompt itself, with no retraining. That point comes from the Claude documentation used as the knowledge base in the Claude Cookbook guide "Retrieval augmented generation" (published July 2, 2024). The guide builds a related technique, Retrieval Augmented Generation (RAG), which lets Claude draw on your internal knowledge bases or customer support documents to answer domain-specific questions. Its recorded run used Claude 3 Haiku to generate the answers.